Step 5 of the Zoom plugin's Meeting SDK Windows runbook is titled "Confirm Cleanup + Upgrade Posture". For cleanup, it says to leave the meeting and release SDK resources cleanly, and to remove listeners and subscriptions during component or app teardown. For upgrades, it says: "Re-check quarterly version enforcement windows before release updates." The Zoom plugin is a partner-built Claude plugin in Anthropic's `knowledge-work-plugins` repository.